A C# client of Claude Managed Agents (beta) can miss the first events of a turn if it sends its message before the session's event stream is connected, since earlier events are never delivered on the stream. Calling plain `StreamStreaming` first doesn't prevent this, because that version waits for the first read to make its connection. The fix is to go through `WithRawResponse`, await the call, and send afterwards:

```csharp
var events = client.Beta.Sessions.Events;
using var stream = await events.WithRawResponse.StreamStreaming(session.ID);
await events.Send(session.ID, new() { Events = [new BetaManagedAgentsUserMessageEventParams
{
    Content = [new BetaManagedAgentsTextBlock { Text = "Write a script that prints the first 20 primes" }],
}] });
```